# Code review: a spend limit approval tool built on the Anthropic Rust SDK

The pull request adds an admin tool that uses the beta organization resources of the Anthropic Rust SDK (anthropic-sdk-rust) to show spend limit increase requests and decide on them. These are the calls and the author's comments:

```rust
// returns Page<BetaSpendLimit>
client.beta().organization().spend_limits().effective().list(effective_params).await

// GET /v1/organizations/spend_limits/increase_requests
client.beta().organization().spend_limits().increase_requests().list(list_params).await

// both return BetaSpendLimitIncreaseRequest
client.beta().organization().spend_limits().increase_requests().approve(approve_params).await
client.beta().organization().spend_limits().increase_requests().deny(deny_params).await
```

**Comment 1: wrong item type.** `effective().list(EffectiveListParams)` hits `GET /v1/organizations/spend_limits/effective`, and the awaited value is `Page<BetaSpendSummary>`. Please correct the comment, because these items are not `BetaSpendLimit`.

**Comment 2: wrong path.** The Rust call chain nests `increase_requests()` under `spend_limits()`, yet the URL does not nest that way. `list(IncreaseRequestListParams)` calls `GET /v1/organizations/spend_limit_increase_requests` and yields `Page<BetaSpendLimitIncreaseRequest>`.

**Comment 3: the two decisions return different types.** Only half of the last comment holds. `deny(IncreaseRequestDenyParams)` posts to `/v1/organizations/spend_limit_increase_requests/{spend_limit_increase_request_id}/deny` and does return `BetaSpendLimitIncreaseRequest`. Approval is different: `approve(IncreaseRequestApproveParams)` posts to `/v1/organizations/spend_limit_increase_requests/{spend_limit_increase_request_id}/approve` and returns `IncreaseRequestApproveResponse`. Each branch needs handling for its own type.

**Comment 4: a suggestion.** For a detail screen about a single request, use `retrieve(IncreaseRequestRetrieveParams)` on the same resource. It sends `GET /v1/organizations/spend_limit_increase_requests/{spend_limit_increase_request_id}` and returns one `BetaSpendLimitIncreaseRequest`.